`subagents.predefined_agents` and `workflows.predefined_agents` are lists in a Claude Managed Agents (beta) agent's configuration that name other agents. Each listed agent is held at its listed version, and updating that agent does not move the entry. The entry changes only when the agent that owns the list is updated and the update sends the list again, naming either the new version or no version.